**I'm building an admin form for our agents and want input validation to match the API. How long can the prompt, the description and our own tags be?**

Those correspond to three optional fields on `agents.create()` in Claude Managed Agents. The `system` field holds the system prompt, which defines how the agent behaves, and allows up to 100K characters. The `description` field describes the agent and allows up to 2048 characters. Your tags go in `metadata`, an object of arbitrary key-value pairs with three limits: at most 16 pairs, keys of up to 64 characters, and values of up to 512 characters. Your form can let users leave all three blank, since only `name` and `model` are required to create an agent.